**Q: Chasing intermittent 429s from the Claude API in TypeScript. Debug logging is on, but the error body of the retried attempts never appears. Bug?**

That's expected. Even at `'debug'`, its most verbose level, the Anthropic TypeScript SDK doesn't log the body of an error response that it retries, and 429 Too Many Requests is one of the statuses that it retries by default.

Three kinds of bodies are left out of debug logs:

* Error responses that the SDK retries.
* File uploads and downloads.
* Streamed responses, with one exception: an event that the SDK can't parse does get logged.

While investigating, you can disable retries so that the failure reaches your code as a thrown `Anthropic.APIError`, whose `status` and `headers` properties describe the response:

```typescript
const client = new Anthropic({
  logLevel: "debug",
  maxRetries: 0
});
```